**Q: I'm typing out input schemas for my Claude browser executor. Can one "target" type cover every member, or do they differ?**

They differ, and `browser_toolset_20260801` uses three shapes.

`Target` means either a coordinate or a referenced element. It's accepted by `hover` and the five click members: `left_click`, `right_click`, `middle_click`, `double_click`, and `triple_click`.

`CoordinateTarget` means a coordinate only. It applies to `left_click_drag` (for both `from` and `target`), `left_mouse_down`, `left_mouse_up`, `mouse_move`, and `scroll`.

`RefTarget` means an element reference only, like the `[ref_2]` tags in `read_page` output. It applies to `scroll_to`, `form_input`, and `file_upload`, the last of which is disabled by default.

Check each call against the shape its member accepts, and validate coordinates against your viewport, because the API leaves that check to your executor.